**Domains on the form, location and token cap elsewhere**

Blocking a site for a Claude Managed Agents agent (beta header `managed-agents-2026-04-01`) can be done on the Claude Console's agent form: open the Built-in tools card and use the `web_search` or `web_fetch` row, which also accepts allowed domains. Localizing search with `user_location` or capping fetched content with `max_content_tokens` takes a different route. Those two values are entered in the agent's configuration through the Raw view.